**Why does Claude stop reasoning once my tools return?**

*I'm building my first agent on the Claude API and turned on extended thinking with `budget_tokens`. I get a nice thinking block at the beginning, then Claude calls a tool, I send back the result, and there's no more thinking. Did I break something?*

Nothing is broken. With extended thinking and no beta, Claude does its thinking a single time, at the start of the turn. Thinking again after tool results is called interleaved thinking, and you request it by sending this beta:

```text
interleaved-thinking-2025-05-14
```

The beta works only on certain models, so confirm that yours supports interleaving. Claude Opus 4.6, for one, ignores it; on that model, switch to adaptive thinking to get thinking after tool results.